An adjunct hired late to teach Intro to Psychology has only last year's PDF and a rough outline. She worries that this is too little to get useful help on topic order, and she considers writing up learning goals for every session first. That is unnecessary. To have Claude map which syllabus topics depend on which, the one required piece of context is the working syllabus, attached to the chat. A previous syllabus as a PDF works, and a topic list with week numbers is enough. She attaches the file, asks Claude which topics students need before later ones make sense, and Claude draws the course as a graph with locked weeks in one color and movable weeks in another.